Getting Skills running in the Claude web or desktop app involves two places. The prerequisite, a toggle labeled Code execution and file creation, sits under Settings > Capabilities, reached by clicking your name in the lower left corner. That toggle is absent on Team and Enterprise plans, where it belongs to an organization Owner in Organization settings. To turn a particular skill on or off, click it and use the switch at the top of its page. The list of skills to click opens from the left sidebar, under Customize > Skills.